The Substrate Claim Status plugin for Claude checks the status of healthcare claims, and its Claude marketplace listing names three uses for it. The first is following up on aging claims. The second is investigating outstanding A/R, short for accounts receivable. The third is reducing manual follow-up with payers, the parties that pay claims. These uses are the listing's own description, and the plugin requires a Substrate account.